At a marina, an agent books boat slips by clicking through a desktop reservation program. It ran well on Claude Haiku 4.5, but every request came back as a 400 error once the developer pointed it at `claude-haiku-5-5`.

The cause is the tool declaration. Computer use, the feature that lets Claude operate the program, works on Claude Haiku 4.5 through the `computer_20250124` tool and the `computer-use-2025-01-24` beta header. Claude Haiku 5.5 returns a 400 error for any request that declares `computer_20250124`. It uses a toolset instead.

The fix to the Messages API code has three parts. Drop the `computer-use-2025-01-24` header. Replace the `tools` entry with this one:

```json
{"type": "computer_toolset_20260801"}
```

Then make the other request and agent-loop changes described for migrating from `computer_20251124`, since swapping the entry is not the whole migration.